# Moving terminal habits from Claude Code to Claude Tag

Claude Tag runs Claude Code sessions from Slack, in a sandbox that can't read your machine. Your `~/.claude` directory, personal `settings.json`, shell environment and locally configured MCP servers therefore never load into a Claude Tag session. They keep working when you run Claude Code in your terminal. Most local settings have a channel-wide counterpart that an admin sets, and a few have none. This guide covers four controls that terminal users reach for.

**To choose a model.** In the terminal you run `/model`. In Claude Tag, an admin sets a default model for each channel. If you need a different model for a particular task, you can switch models within the thread.

**To turn on fast mode.** The replacement for `/fast` is a message in the thread:

```text
@Claude !fast
```

It turns on fast mode for that one thread. An Owner has to allow fast mode first, and the command works only after that.

**To change the effort level.** Claude Tag has no counterpart here. Effort isn't configurable, and sessions run at the default effort of the model in use.

**To approve actions.** In the terminal you answer permission prompts as they appear. Claude Tag sessions run in auto mode instead, where Claude's permission checker reviews each action and can stop it. You don't approve in the moment. An admin pre-approves routine actions with auto mode allow rules, so take a routine action that needs pre-approval to an admin.